An insurance broker's developers have a working policy-comparison chat on the Messages API and a roadmap item to build a renewal agent with Managed Agents. They would like to pick a platform once, one where both products can build on Claude's reasoning from earlier turns.

Preserved thinking is the feature that determines which earlier thinking blocks a model can use. Three platforms list it for Managed Agents as well as the Messages API:

- The Claude API
- Claude Models on Google Cloud (Anthropic managed)
- Claude Platform on AWS

The first two list nine models. Claude Platform on AWS lists seven, leaving out Claude Mythos 5.2 and Claude Mythos 5.1. On supported models the feature is always on in both APIs.

Amazon Bedrock, Amazon Bedrock (bedrock-runtime), Claude Models on Google Cloud (Google managed), and both Microsoft Foundry hostings list preserved thinking for the Messages API only.